Two kinds of token are refused before a signing key is even looked up: those that try `alg=none` or algorithm confusion, and those whose `iss` (issuer) claim is not an exact match for an accepted issuer. For tokens that remain, keys are chosen from a per-issuer store using `iss`, so one issuer's keys are never used to check another issuer's token. ES256 is the only algorithm allowed. These are the token-verification rules of the Claude Tag Custom Gateway sample, published on GitHub as anthropics/claude-tag-wif-gateway-sample.